**A student's code question is refused**

Imagine a tutoring app built on Claude Fable 5.1 in which the prompt pastes a student's exercise and asks, "Does this program compile without errors?" Nothing in the request is harmful, yet the response may come back with `stop_reason: "refusal"`, because questions about compiling are among the situations that make safety-classifier false positives likelier. Rewording the prompt reduces the risk. The phrasing to use is "Are there any bugs in this program?"